**I'm new to contributing to MCP. What happens early in a release cycle, long before anything gets frozen?**

Two milestones open the Model Context Protocol (MCP) specification release cycle.

Planning begins 8 months before release. At this stage the Core Maintainers propose a roadmap and gather feedback on it from maintainers and working groups.

Core Maintainer review opens 6 months before release. Priorities are published at that point, and scheduled reviews of SEPs (proposals to change the MCP specification) begin.

So roadmap feedback is gathered from the 8-month mark, and a proposal's scheduled review can start from the 6-month mark. Review then closes at soft freeze, 2.5 months before release.